The founder of a small recipe-sharing site shows her team two charts every month. One counts everyone who has ever signed up, and it climbs steadily. The other counts tickets her engineers closed. She still cannot tell whether the product is doing well.

Both charts match mistakes named by the metrics-review skill in Anthropic's product-management plugin (GitHub repository anthropics/knowledge-work-plugins). The first is a vanity metric, which the skill defines as a metric that always goes up but does not indicate health; its examples are total signups ever and total page views. The second belongs to an output dashboard, one that measures team activity, such as tickets closed or PRs (pull requests) merged, instead of user and business outcomes. To fix her report, she would replace the lifetime total with indicators of product health, such as activation or retention, and report outcomes in place of ticket counts.